**claude.ai subscription login and connectors in Claude Code**

A claude.ai subscription login is the condition under which claude.ai connectors carry over to Claude Code. A connector is a service you connect at claude.ai/customize/connectors. Once it's connected under the account you use in Claude Code, it appears in Claude Code automatically if that subscription login is the active authentication method. Claude Code's error for Anthropic-hosted Model Context Protocol (MCP) servers points to the same requirement with the words ``requires `claude auth login` ``.